**The Python SDK client under Kubernetes WIF**

The `anthropic.Anthropic` client in the Python SDK needs no constructor arguments inside a Kubernetes pod set up for Workload Identity Federation (WIF). It takes its federation settings from the pod's environment: `ANTHROPIC_IDENTITY_TOKEN_FILE`, `ANTHROPIC_FEDERATION_RULE_ID`, `ANTHROPIC_ORGANIZATION_ID`, `ANTHROPIC_SERVICE_ACCOUNT_ID` and `ANTHROPIC_WORKSPACE_ID`. This example sends one message to `claude-opus-5-6` through the Claude API and prints the first text block of the reply.

```python
import anthropic

client = anthropic.Anthropic()

message = client.messages.create(
    model="claude-opus-5-6",
    max_tokens=1024,
    messages=[{"role": "user", "content": "Hello, Claude"}],
)
print(next(block.text for block in message.content if block.type == "text"))
```